After a long debugging session, a mobile developer's notebook still has variables named with single letters, comments that restate each line, noisy print output and a stray error trace. She wonders how much of it would be flagged. The cookbook-audit skill in the anthropics/claude-cookbooks repository addresses all of it in the code quality and output items of its checklist.

For the code, it calls for no hardcoded API keys, which detect-secrets checks automatically, along with meaningful variable names and comments that explain "why" rather than "what". For outputs, it expects no verbose debug output, while relevant API responses should be shown. Stack traces belong only where the notebook is demonstrating error handling, so her leftover trace should go unless it serves that purpose.